`deleted_at` affects what the Claude Compliance API returns in a chat's `tags` field: once a Claude Enterprise chat is deleted and `deleted_at` is set, `tags` is `{}`. Eligibility has the same effect. If the chat's organization isn't eligible for tags, List chats and Get chat messages also return `{}`. In both cases the field remains an empty object rather than becoming `null`.